**Q: Steps to set up an approved list of desktop extensions for Claude Desktop?**

On a Claude Team or Enterprise plan, this feature is the allowlist. Build it before you turn it on.

1. Go to **Organization settings > Connectors** and find **Allowed extensions**. It's under **Desktop extension allowlist** or, on some Enterprise plans, **Claude Desktop**.
2. Select **Add desktop extensions**, select an extension, and then select **Add to your team**. Repeat for every extension you want to allow, including the ones you uploaded.
3. Turn on the **Limit the desktop extensions that your team can install on their desktop.** toggle. Claude shows **Allowlist enabled.**

The toggle needs an Owner or, on Enterprise plans, a member whose custom role has **Owner access**.